**Turning production incidents into permanent evals**

Every production incident should leave behind a lasting regression test for the coding agent, written by whichever team owned that incident. The suite needs a steady supply of new cases for a further reason: improving models mean that older cases no longer discriminate, so ongoing monitoring has to provide fresh ones. Anthropic's AI-native SDLC playbook, dated August 21, 2026, makes these points about evals (a prompt plus checks that define an acceptable result) and asks teams to treat the collection as a "live suite."